**The Kubernetes install commands for self-hosted Claude Managed Agents use paths like `kubernetes/server/chart`. Relative to what? I have no such folder.**

Those paths are relative to the top directory of the release archive. Download the archive, extract it, and run every install command from that directory.

The download requires access. Contact your Anthropic account team to request it. If you belong to a Claude Console organization that already has access, sign in to the Claude Console and switch to that organization.

The machine that runs the commands needs five tools:

- `helm`
- `kubectl`
- `docker buildx`
- `openssl`
- the `ant` CLI